A solar installer has spoken with a homeowner who is still an early prospect, and she wants the conversation recorded against both the homeowner and a pending job. The homeowner turns out to be an unconverted `Lead` in Salesforce, and Salesforce rejects an activity that names a Lead and an Opportunity (a deal) together.

The `crm-autopilot` skill in Anthropic's small-business plugin works within that rule. It reports the match to her as a lead. It logs the activity with `WhoId`, the person field, set to the lead's `Id`, and with no `WhatId`, the field that would point to the deal. It then tells the installer that the deal is unset and that it attaches once the lead is converted.